**Code review: a retry handler for Claude Messages API errors (Python)**

The submitted helper receives the HTTP status and the parsed JSON body of a failed Messages API call:

```python
def should_retry(status, body):
    return status == 429 and body["error"]["type"] == "rate_limit_error"
```

**Comment 1: two conditions are merged.** The Claude API returns HTTP 429 with `rate_limit_error` for an ordinary rate limit. It returns the same status and type when usage is paused because the organization hit its usage tier's monthly spend cap. This helper would retry both.

**Comment 2: retries suit only one of them.** Rate limiting uses a token bucket, meaning that capacity refills continuously up to the limit instead of resetting on a schedule. A short burst can trip it, because 60 requests per minute might be enforced as 1 per second, and capacity then comes back over time. A spend-cap pause is different. Its response has no `retry-after` header, and all retries fail until access resumes, including those that the SDK makes automatically.

**Suggested change.** On the Messages API, check `error.details.error_code`:

```python
def should_retry(status, body):
    error = body["error"]
    if status != 429 or error["type"] != "rate_limit_error":
        return False
    code = (error.get("details") or {}).get("error_code")
    return code != "enforced_spend_limit_reached"
```

**Comment 3: surface the message.** When the code is `enforced_spend_limit_reached`, log `error.message` and alert a person. The text starts with "You have reached your API usage limits" and states the date and time at which access resumes.